**Q: My Bedrock session has an S3 mount, and session creation doesn't wait for the sandbox. Where do mount failures show up?**

They show up as `session.error` events. For a Claude Managed Agents session on Amazon Bedrock (beta API) that has an `s3_mount` or `s3_object` resource, those events report a failed mount, a failed copy, or a `working_directory` that cannot be created.

That list is not exhaustive: `session.error` events can report other causes as well, so your handler should not assume that every such event is about S3 or the working directory. Watching them matters because, in a session with one of these S3 resources, a `POST /anthropic/v1/sessions` request with `initial_events` still creates the session when the sandbox does not start.